**System messages partway through a chat: Claude Sonnet 5 on Bedrock?**

*Asked tersely:* Claude Sonnet 5, Amazon Bedrock. Can I drop new system instructions into the middle of a conversation?

**Answer:** Not with that model. The feature you mean is called mid-conversation system messages: `role: "system"` entries placed in the `messages` array. On Amazon Bedrock's `bedrock-runtime` endpoint it works through the InvokeModel API and only on select models, and Claude Sonnet 5 isn't one of them. You have two ways forward. Either migrate to a model that supports the feature, or put your instructions in the request's top-level `system` field. The same choice applies to any other unsupported model. The supported models appear under Amazon Bedrock (`bedrock-runtime`) in the feature's Availability information.